A department head ended work with a consultancy last year and assumes that the company owes it nothing further. A second contract, with a current supplier, runs out in two months and nobody has noticed. The vendor-check skill in Anthropic's Legal Productivity Plugin, from the anthropics/knowledge-work-plugins repository, tells Claude to raise both cases when each vendor is checked. An agreement approaching expiration within 90 days is highlighted prominently, which covers the contract with two months left. An agreement that has expired but may still have surviving obligations, such as confidentiality or indemnification, is flagged, which could apply to the consultancy. The skill does not provide legal advice, so qualified legal professionals should verify these flags against the original documents.